Any request for a Claude Enterprise MCP tunnel can be received by any tunnel client connecting with that tunnel's connect token. The token appears a single time, at creation, and its expiry date should be written down so that it can be tracked. Its lifetime comes from the **Expires in** choice that an Owner makes, along with a name, after going to **Connect tokens > Create connect token** on the tunnel's page in claude.ai.